A graduate student preparing her thesis defense wants to know one thing before installing anything: can Claude add new items to her task app and change them later, or can it only look at what is already there?

The tool list of Things (AppleScript) answers her question. This Claude Desktop extension, which connects to the Things task manager through AppleScript automation, provides 21 tools in all. Four of them are named for adding or updating items:

- `add_todo` and `add_project` are the creation tools.
- `update_todo` and `update_project` are the update tools.

For her defense, `add_project` is the tool that matches starting a new project, and `add_todo` matches adding a single task such as booking a room. When plans shift afterward, `update_todo` and `update_project` are the tools for revising a to-do or a project that already exists.